A solo regulatory lawyer at a logistics firm wants to forward the week's agency developments to colleagues without copying text out of a chat window. The reg-feed-watcher skill, in the regulatory-legal plugin of Anthropic's claude-for-legal repository, puts its digest in the chat by default. It also writes a shareable Markdown file whenever the output has one or more items ranked above the FYI tier.

The location comes from `~/.claude/plugins/config/claude-for-legal/regulatory-legal/CLAUDE.md`. If `Digest output path` is set there, the skill writes to that path. If it is unset, the default is `~/regulatory-legal-digests/reg-digest-YYYY-MM-DD.md`. Parent directories are created if needed.

There is one opt-out. When CLAUDE.md explicitly sets `Digest output → chat only`, no file is written. To get his forwardable copy, the lawyer leaves that setting off.